**Do Slack messages survive when a channel is removed from Claude Tag?**

They do. The Slack channel itself and every message in it are unchanged after the removal. What goes away, permanently, is on the Claude Tag side: the channel's settings, Bundle Targets, sessions and transcripts, memory, routines and published artifacts. This is the behavior of the Claude API's Remove Slack Channel endpoint, a beta organization endpoint called as `DELETE /v1/organizations/claude_tag/slack_channels/{id}`.